**Is AI bias just stereotypes and politics, or is there more to it?**

*I always figured "biased AI" meant a chatbot saying something stereotyped or taking a side in an election. Is that the whole list?*

No, those are only the most familiar forms. Anthropic, the company that makes Claude, describes bias in AI models as including stereotyping and political bias but also taking less direct shapes. A model can be biased by defaulting to certain types of answers or perspectives. It can also be biased by giving better quality responses in specific languages. Neither of these involves an openly slanted statement, so they are easier to overlook than a stereotype or a partisan remark.